**Plan limits and address formats in Zoom validation errors**

Because the maximum duration depends on the Zoom plan, no one ceiling applies to every account. A Zoom REST API request whose duration is too long gets an "Invalid field" error on `duration`. A badly formatted email address produces the same "Invalid field" error, this time on `email`. Both cases come from the common field errors listed in the Zoom plugin's common-errors reference in Anthropic's knowledge-work-plugins repository.